`delete(InviteDeleteParams)` on `client.beta().organization().invites()` deletes an organization invite in the Anthropic Rust SDK. This beta method calls `DELETE /v1/organizations/invites/{invite_id}`, and awaiting it returns an `InviteDeleteResponse` rather than a `BetaOrganizationInvite`. It is one of four methods on the invites resource, alongside `create`, `retrieve` and `list`. The resource has no `update` method.

```rust
// params is an InviteDeleteParams; returns InviteDeleteResponse
client.beta().organization().invites().delete(params).await
```